**Clarity tools and Pulse tools in the Duvo plugin for Claude: a comparison**

The Duvo plugin for Claude links a user's Duvo workspace to Claude. Its marketplace listing says that, besides starting and monitoring agent runs and managing case queues, the user can "pull up Clarity processes and Pulse dashboards." Clarity is the name attached to processes in that phrase, and Pulse is the name attached to dashboards. Each has its own tools, the named operations that the plugin provides, and each name appears inside the tool identifiers.

| | Clarity | Pulse |
|---|---|---|
| Item named in the listing | Processes | Dashboards |
| Tools include | `createClarityProcess`, `createClarityProcessLabel`, `createClarityProcessLink`, `createClarityLandscapeNode`, `assignClarityProcessLabels` | `answerPulseDashboardQuestion`, `attachPulseDashboardConnection` |
| Opening verbs of those tools | create, assign | answer, attach |

The five Clarity tools shown here lean toward creation. Four start with `create` and are named for a process, a process label, a process link and a landscape node. Labels appear twice, with `createClarityProcessLabel` in the singular and `assignClarityProcessLabels` in the plural. Only `createClarityLandscapeNode` lacks the word "Process."

The two Pulse tools shown here use different verbs. `answerPulseDashboardQuestion` is named for answering a dashboard question, and `attachPulseDashboardConnection` is named for attaching a connection to a dashboard. Both contain the full phrase "PulseDashboard," which makes them easy to tell apart from the Clarity group.